# Glossary of time and retry controls in the Anthropic TypeScript SDK

These terms govern how long a Claude API request made with `@anthropic-ai/sdk` may run and how often it is repeated.

**Attempt.** One try at sending a request. A single method call can involve several attempts.

**`maxRetries`.** The number of extra attempts after a retryable failure. The default of 2 allows three attempts altogether. Connection errors, timeouts, 408, 409, 429 and 5xx responses qualify. A value of `0` on the client switches retrying off everywhere, and `{ maxRetries: 5 }` as the second argument of `client.messages.create()` affects only that call.

**`x-should-retry`.** A response header whose value is `true` or `false`. When it is present, the SDK obeys it rather than the status code.

**`retry-after`.** A response header that tells the SDK how long to pause before the next attempt. The alternative is a short exponential backoff.

**`timeout`.** The ceiling for one attempt, in milliseconds, 10 minutes unless changed. `new Anthropic({ timeout: 60 * 1000 })` gives every attempt one minute, and `{ timeout: 120 * 1000 }` as a second argument overrides one call. Any value also disables the check that refuses long non-streaming requests.

**`streamIdleTimeout`.** The longest silence tolerated on a stream that has begun, in milliseconds. It defaults to 5 minutes, accepts `null` for no limit, and can be set on the client or on a request.

**`bodyTimeout`.** An option of the `Agent` class in `undici` version 7, not of the SDK. It raises the separate 5-minute limit in Node.js `fetch`, which `streamIdleTimeout` leaves untouched:

```typescript
import Anthropic from "@anthropic-ai/sdk";
import { Agent } from "undici"; // version 7

const client = new Anthropic({
  streamIdleTimeout: 15 * 60 * 1000,
  fetchOptions: { dispatcher: new Agent({ bodyTimeout: 15 * 60 * 1000 }) }
});
```